# A Recorded Meeting, Event by Event

The webhooks skill of the Zoom plugin, a partner-built Claude plugin in anthropics/knowledge-work-plugins, includes a reference of the webhook events that Zoom sends. This timeline follows an imagined recorded meeting and names the event that the reference assigns to each action. The order comes from the story, and a real meeting may include different actions.

**Before the meeting.** A host creates the meeting, which corresponds to `meeting.created`. A later change to the meeting corresponds to `meeting.updated`. Had the host deleted it, the event would have been `meeting.deleted`.

**The opening.** The meeting begins with `meeting.started`. When a participant joins, Zoom sends `meeting.participant_joined`. Someone begins recording, and `recording.started` reports it.

**The middle.** A presenter shares a screen, which produces `meeting.sharing_started`, and the end of that share produces `meeting.sharing_ended`. The recording is paused for a break and then picked up again, matching `recording.paused` and `recording.resumed`. One attendee leaves early, and Zoom sends `meeting.participant_left`.

**The close.** The recording stops with `recording.stopped`. The meeting finishes with `meeting.ended`, which completes the set of five meeting lifecycle events alongside created, updated, deleted and started.

**Afterward.** The event `recording.completed` signals that the recording is ready for download. It is a different event from `recording.stopped`, which the reference describes only as "Recording stopped". Two more recording events remain for the case where the recording is discarded: `recording.trashed` and `recording.deleted`. Together with started, stopped, paused, resumed and completed, they bring the recording group to seven events.